**Pre-installed Python libraries: a fixed set**

Pre-installed libraries are the only Python packages available in the Claude API code execution tool. The container has no internet access, so downloading or installing more at runtime is impossible. Alongside a file-processing group, the set includes:

| Purpose | Libraries |
| --- | --- |
| Data science | pandas, numpy, scipy, scikit-learn, statsmodels |
| Visualization | matplotlib, seaborn |
| Math and computing | sympy, mpmath |
| Utilities | tqdm, python-dateutil, pytz, joblib |